Video calls in a Unity language-practice app worked reliably last month. Since the build engineer applied an update, they behave differently from one run to the next, and he is trying to work out what changed.

The fast decision tree of the Video SDK Unity runbook, in the partner-built Zoom plugin of Anthropic's knowledge-work-plugins repository, has a line for this symptom: "Inconsistent behavior after update -> wrapper/native SDK version mismatch." For his Zoom Video SDK integration, that points to the wrapper and the native SDK being at versions that do not match, so he compares the two.

The same runbook says to re-check SDK version compatibility before deployment updates, and it warns that SDK and API names can drift by version.